Receptionists at a veterinary clinic use an assistant that answers questions about appointment policies. Its developer sees the same policy text billed at full price on every call and wants Claude to reuse it. Prompt caching on the Claude Messages API does this by resuming from a stored prompt prefix, and it can be switched on in two ways.

Automatic caching takes a single field at the top level of the request body:

```json
{ "cache_control": { "type": "ephemeral" } }
```

Explicit cache breakpoints put that same `cache_control` object on individual content blocks, each marking where a cached prefix ends.

All active Claude models support both methods. The platform can narrow the choice: Amazon Bedrock (`bedrock-runtime`) does not offer automatic caching, so a clinic deployment there has explicit breakpoints as its only route.